Replacing a skill shows up in the Claude Compliance API's `GET /v1/compliance/activities` feed under one of two types, depending on the skill. If the skill works as a plugin, the event is logged as `claude_plugin_version_created`. Otherwise it is logged as `claude_skill_replaced`, and the optional, nullable `skill_version` on that record names the version the skill has once the replacement is done, not the version it had before.